A sales enablement lead named Tobias is setting up two workspaces in Claude on the same morning. One holds product descriptions that the whole company should be able to use. The other is a half-finished pitch outline meant for just two coworkers.

Both belong in Claude projects, and on a Team or Enterprise plan he picks the audience at the moment he creates each one. There are two initial visibility options:

- **Public:** everyone in the organization can view and use the project.
- **Private:** only invited members can view and use the project.

Tobias chooses Public for the product descriptions, which assumes that public projects are enabled for his organization. For the pitch outline he chooses Private and then invites the two coworkers. "Public" here means the members of his own organization.